**Affinity on the Claude Marketplace**

Affinity is one of the listings on the Claude marketplace, where it is introduced with the line "Spend more time on your craft by automating repetitive tasks with Claude and Affinity." The integration rests on the Affinity MCP server, the component that connects Claude to the Affinity by Canva desktop app.

The listing describes two ways in which the server saves time. One is automating repetitive tasks. The other is creating entirely new Affinity tools and workflows, which can be saved and reused when they are needed.

Three key capabilities are named on the listing. The first is automation of repetitive work, with naming layers and batch image edits given as examples. The second is building new tools and workflows with custom dialogs directly in Affinity. The third is saving favourite workflows as reusable scripts in Affinity's Scripting panel.

The Affinity MCP server runs locally, on the user's own device. It is active only when two applications are running together: Claude desktop and Affinity. If either one is closed, the server is not active. The listing adds a maintenance condition as well, which is that the user needs to stay up to date with the latest version of the Affinity desktop app.